Sales staff at a manufacturer keep their customer visit notes in digital notebooks and have asked IT to make them reachable from Claude. Dana, the admin, knows that some laptops in the field have not been updated for a while, and she wonders whether she can switch the feature on today.

The company runs Claude Desktop on third-party (3P), which sends model inference through a provider the organization configures. Its built-in Microsoft 365 connector gained OneNote support, as announced in the Claude changelog on Dec 10, 2026.

The order of steps matters. First, every computer in the organization must have version 19.9903.0 of the Claude desktop app. Only after that does Dana add OneNote's new permissions to the connector's scope setting, where admins choose what users can use. She should therefore wait until the field laptops have that version before adding the permissions.